`kpler_get_compliance_screening` and `kpler_get_vessel_risks` are the compliance and risk tools of the Kpler MCP connector. The connector is a Claude marketplace plugin that gives Claude access to Kpler's maritime and commodities intelligence, and compliance risk is among the areas its listing names. Both tools are read-only, as are all of the connector's operations.